The "Exempt the tunnel client" option limits what a TLS-intercepting forward proxy reads from a Claude Enterprise MCP tunnel stack. The connect token stays hidden, and the proxy's view is confined to the setup component's requests and the setup token. It has two costs. An exemption is needed for two hostnames, and the exempt connections carry no Tenant Restrictions header, which means Tenant Restrictions, the network-level access control, don't apply to them.